The `anthropic-java` artifact contains the Anthropic Java SDK, which connects Java programs to the Claude API. Maven users install it by declaring a dependency whose `groupId` is `com.anthropic`, whose `artifactId` is `anthropic-java`, and whose `version` is `3.27.0`. The full declaration looks like this:

```xml
<dependency>
    <groupId>com.anthropic</groupId>
    <artifactId>anthropic-java</artifactId>
    <version>3.27.0</version>
</dependency>
```